**`compactBeforeNextTurn()`, `pushMessages()` and `setMessagesParams()` during a compaction response (Anthropic TypeScript SDK)**

These three methods of the beta tool runner behave differently while your loop is handling the compaction response, the summary message with `stop_reason: 'compaction'` from the `compact-2026-09-04` beta. `compactBeforeNextTurn()` does nothing, which keeps a token threshold from compacting twice. `pushMessages()` throws, and so does `setMessagesParams()` when it replaces `messages`, because the compaction response is about to take the place of the history. Changing other params through `setMessagesParams()` is still allowed.